**I set one of my local server's tools to Blocked in Claude Desktop on 3P, so the server's widget can't use it either, right?**

That assumption is wrong on Claude Desktop 19.28495.1 or later. It concerns MCP Apps, the interactive widgets that some servers return, from a local MCP server that you added under **Settings > Developer** or as an extension. In a Code session on the device or in WSL, such a widget can call its own server's tools with no approval prompt, including a tool that you turned off or set to **Blocked** for Claude.

Organization settings are treated differently. Claude Desktop refuses the widget's call to a tool that your organization blocks, and a tool that the organization sets to `ask` doesn't run unprompted: 20.3155.0 or later asks you about each call, and earlier versions refuse it.